**Fetching the next batch of events from a Managed Agents session**

If a job checks on a Claude Managed Agents session (beta) from time to time rather than streaming, it polls with `GET /v1/sessions/$SESSION_ID/events`. Because that listing is paginated, the job may have more events to collect after the first response. It asks for them by repeating the request with a value such as `page_abc123` in the query string:

```bash
curl "https://api.anthropic.com/v1/sessions/$SESSION_ID/events?page=page_abc123" \
  -H "Content-Type: application/json" \
  -H "x-api-key: $ANTHROPIC_API_KEY" \
  -H "anthropic-version: 2026-10-21" \
  -H "anthropic-beta: managed-agents-2026-04-01"
```

The query parameter that takes this value is named `page`.